Tendai maintains a shared repository for a logistics startup. He had put variables in the project's Claude Code settings file to switch on telemetry export for everyone who works in it. After the team upgrades, the export no longer starts, and he wants to know what happened to his variables.

Claude Code 2.1.282 changed project and local settings to ignore OpenTelemetry variables that turn on export, set its endpoint or capture content. `CLAUDE_CODE_ENABLE_TELEMETRY` and `OTEL_LOG_*` are examples. Tendai's entries are in a project settings file, so they are skipped.

The same release gives him three places to confirm this: a notice at startup, an entry in `/status`, and an entry in `claude doctor`. Each lists the telemetry variables in a project's settings files that were ignored, along with any that turned telemetry off.

```bash
claude doctor
```